The teacher plan outline in the math reference of the `k12-lesson-differentiation` skill (anthropics/k12-teacher-skills) defines the content and order of the document's `sections`. Each `##` heading, such as `## Formative Check`, becomes one entry in `sections`, and the text beneath it becomes that entry's blocks. Claude is told to use `from_shared` blocks for the standard, the misconceptions and the exit ticket, and `labeled` blocks for the fields that appear in bold.